**Cached messages lost while tools and system prompt remain cached**

An application that uses prompt caching on the Claude API may find that its cached messages were invalidated from one request to the next, even though the system prompt and tool definitions are still cached. One cause of this pattern is a different tool-calling mode on the second request. That mode is set by the `tool_choice` parameter, whose types are `auto`, `any`, `tool` and `none`. Altering it between requests invalidates the messages only. Keeping the same `tool_choice` value throughout a conversation avoids this source of invalidation.